The "Don't report these" list in REVIEW.md, from Anthropic's anthropic-sdk-rust repository, covers a missing runtime check of an API response, a missing runtime type check of input the caller's types cover, and missing client-side validation. Reviewers are also told not to suggest one as an idiom or for robustness. Two exceptions exist: a value that decides a security or permission question, and reading into an error body that may not be an object, where that read would otherwise throw (the fields it reads still pass through as-is). The list also excludes what an application can do to its own process, credentials or telemetry.